Two sets of instructions can appear to cover one stop of a Claude response: the steps documented for another Claude Platform feature, and the rules for resuming a turn. The resuming rules take over whenever the request has enabled Resumable Messages, which is done with the beta header `resumption-2026-10-08`. On the legal side, the Beta Services section of Anthropic's Service Specific Terms applies to this beta feature, along with the agreement the customer holds with Anthropic, for example the Commercial Terms of Service.